**Q: Where do my answers end up after the corporate-legal cold-start interview? I'd like to look at the actual file.**

The cold-start-interview skill in Anthropic's claude-for-legal repository writes the completed practice profile to this config path, creating parent directories as needed:

```
~/.claude/plugins/config/claude-for-legal/corporate-legal/CLAUDE.md
```

The template at `${CLAUDE_PLUGIN_ROOT}/CLAUDE.md` serves as the section scaffold for that profile. The output is different when the skill is run with `--new-deal`, the flag that skips house setup and goes straight to per-deal context. In that case it writes a deal file:

```
~/.claude/plugins/config/claude-for-legal/corporate-legal/deals/[code]/deal-context.md
```